# Questions and answers: Bedrock Mantle settings in Claude Desktop on 3P

These answers apply to Claude Desktop on 3P, the Claude Desktop configuration that uses a third-party inference provider.

**Must the AWS CLI be installed on each device for Bedrock Mantle?**

No. Mantle is Amazon Bedrock's Anthropic-native API surface. Where the standard Amazon Bedrock provider relies on the AWS SigV4 credential chain, Mantle uses a bearer token and speaks the Anthropic Messages API directly. The AWS CLI, named profiles and IAM Identity Center setup are all unnecessary on the device.

**Which key selects the AWS region?**

`inferenceBedrockRegion` does. It is a string, introduced in version 1.2581.0, that sets the region for the Bedrock runtime endpoint, for example `us-east-1`.

**Can a Mantle deployment request the `flex` or `priority` tier with `inferenceBedrockServiceTier`?**

No, because the Mantle provider ignores that key. The key itself is an enum, available since 1.5186.0, that accepts those two values, travels as the `X-Amzn-Bedrock-Service-Tier` header and stays unset for on-demand.

**What does "origin-pinned" mean for `inferenceBedrockBaseUrl`?**

It limits what a bootstrap server, a server that delivers configuration values to the app, can supply. The delivered URL has to have the same origin as `bootstrapUrl`, and Claude Desktop drops it otherwise. The limit is lifted once `bootstrapOidc` is set. It does not cover values placed in an MDM (mobile device management) profile, the local configuration file or the Enterprise Admin Console.